**I assume Smooth UX is just a pack of animations. Is that right?**

Not according to its Claude marketplace listing. Motion is only one of five techniques that Thinh Le's Smooth UX plugin names, and the listing calls it "cheap motion." The other four concern feedback. First, every click answers, going through pressed, busy and done states. Second is optimistic UI with revert, where the interface updates ahead of confirmation and rolls back if the action fails. Third are content-shaped skeletons, placeholders that follow the shape of the content being loaded. Fourth is instant route feedback when the user navigates. Together these describe how the plugin sets out to make React and Next.js front ends feel responsive.